# Worked example: fixing failing auth tests with `/goal` in Claude Code

A developer wants Claude Code to keep working until the tests in `test/auth` pass. She uses `/goal`, which sets a completion condition that an evaluator model checks after each turn.

**Building the condition.** She assembles the three parts that a durable condition usually contains. The measurable end state is a test result; a build exit code, file count or empty queue would serve for other jobs. The stated check, meaning how Claude proves the result, is that `npm test` exits 0. The constraint is that no other test file gets modified.

```text
/goal all tests in test/auth pass, npm test exits 0, and no other test file is modified
```

**Starting.** She sends nothing else. Entering the command launches a turn at once with the condition as Claude's instruction, and `◎ /goal active` appears with the running time.

**Checking during the first turn.** She runs the bare command:

```text
/goal
```

The status lists the condition, how long the goal has run and the current token spend. It has no turn count or evaluator reason yet, because those two items appear only after the first evaluation.

**Checking later.** A few turns in, the same command also reports how many turns have been evaluated and the evaluator's most recent reason.

**Checking after success.** Once the condition is met, no goal is active. Running `/goal` again in that session makes her terminal show the finished goal's condition, how it ended, its duration, turn count and output tokens. The same summary is available for a goal that ended by its own stop rule.